The Caffeine connector for Claude offers three tools that fall outside its project tools and its `caffeine_chat_` tools:

```
caffeine_auth_status
caffeine_credit_usage
caffeine_local_setup
```

All three are named in the tool list of Caffeine's Claude marketplace listing. Caffeine itself is an AI app builder that deploys apps onto the Internet Computer (ICP), and the connector needs a caffeine.ai account.